It is late afternoon, and Aiko, a technical writer, is halfway through restructuring a documentation repository with Claude Code. The conversation has become very long. She would like to start clean tomorrow without explaining the whole job again.

The Long Session plugin from the Claude marketplace includes `handoff`, which writes or updates a handoff document so that a fresh Claude Code session can continue the current work without the current conversation. Because it updates as well as writes, Aiko can bring an existing handoff document up to date instead of starting a new one. The plugin's listing names moments to use it, including when the long-session hook says that context is large and before executing a plan. A hook here is a part of the plugin that runs on an event, such as after a tool call or when a prompt is submitted.